**Admin deleted someone's profile pic. Logged anywhere?**

Yes. The Compliance API activity feed, `GET /v1/compliance/activities`, has a type for it: `org_member_avatar_removed`. It is written when an administrator takes down the profile picture of another member. Two people appear in the record, so read the right field. The string `user_id` is the tagged ID of the member who lost the picture, while `actor` identifies who performed the removal. To pull only these records, filter on the type:

```
GET /v1/compliance/activities?activity_types[]=org_member_avatar_removed
```